Account, Contact, Opportunity and other relevant objects are what Claude is told to search when a CRM is connected. For a project tracker, the query is mapped to task text search and to filters on assignee, date and project. For cloud storage, it is translated into file query syntax, covering name contains, full text contains, modified date and file type, with attention to file names as well as content. The instructions appear in the `search` skill of Anthropic's enterprise-search plugin.